To learn which indebted portfolio companies could fail their covenants if EBITDA drops 15%, 20% or 25%, Claude might alternate between two kinds of Databricks resources. Plain English questions translated into SQL by Genie open and close the work: they find companies with debt, concentrating on leverage above 4x, and later scan historical financials for worsening working capital trends. In between, organization-defined Unity Catalog functions do the math. At the illustrative private equity firm, `calculate_normalized_ebitda()` sets each baseline and `estimate_debt_capacity()` runs the three decline scenarios. The sequence makes up a covenant breach risk assessment.